A script that creates a Claude Managed Agents session and immediately posts a task can do both in one call. The opening events travel with the create request and are handled in the order given; if any fails validation, no session is created. Since the session then starts in `running`, a client must not wait for an `idle -> running` transition. The optional array for this is `initial_events`, which takes up to 50 `user.message` or `user.define_outcome` events.

```python
session = client.beta.sessions.create(
    agent=AGENT_ID,
    environment_id=ENVIRONMENT_ID,
    initial_events=[
        {"type": "user.message", "content": [{"type": "text", "text": "Run the tests."}]},
    ],
)
```